Priya, a strategy analyst, has run a long research session and ended up with pages of notes. Her director wants something short enough to read before a meeting. She wonders whether the research tool she is using can reshape findings for that kind of reader.

The research agent in Anthropic's GitHub repository anthropics/claude-agent-sdk-demos includes a skill for this job. It is named executive-briefing and lives at `research-agent/.claude/skills/executive-briefing/SKILL.md`. The file holds instructions for turning research findings into executive-ready briefings. Its description states the purpose and the words that activate it:

```
name: executive-briefing
description: "Transforms research findings into executive-ready briefings. Automatically activated when user mentions 'executive', 'briefing', 'C-suite', 'board', 'leadership', or 'presentation'."
```

According to that description, Priya doesn't call the skill by name. Mentioning the board or a presentation in her request is what activates it.